The address mcp.makebox.ai is where the MakeBox for GoHighLevel plugin's connector points. That plugin, available in the Claude marketplace, brings GoHighLevel CRM contacts, conversations, SMS, appointments, pipelines and supported workflows to Claude through MakeBox MCP. In the plugin's list of included components, the connector that reaches mcp.makebox.ai appears under the name Makebox Ghl.